**Q: Admin question: where do I allow users to invite outsiders to Claude artifacts by email, and what's the default?**

Go to Organization settings > Artifacts and look for "Email invitations outside your organization." On Team and Enterprise plans, this setting must be on for the beta email invitation feature to reach outside people. It's on by default on Team and off on Enterprise. Users who don't see the invite option should ask an Owner or Primary Owner.

Enterprise Owners have a narrower alternative: "Email invitations within your parent organization," which allows invitations only to colleagues in your company's other organizations. If your organization has a HIPAA-ready configuration, Owners and Primary Owners can't turn on either setting.